`clear_tool_uses_20250919` has an exception that none of its settings can override. This strategy, part of Claude API context editing (beta header `context-management-2025-06-27`), clears old tool results on the server. It does not clear a tool call that the developer answered with `status: "running"`, and it does not clear that call's results. The exception holds for any value of `trigger`, `keep`, `clear_at_least`, `exclude_tools` or `clear_tool_inputs`.